**Q: My Agent SDK script prints an error result and then dies with an exception anyway. Did I do something wrong?**

No, that sequence is expected. In the Claude Agent SDK, a single-shot `query()` call first yields the error result message and then raises. Put the whole message loop inside a try block: try/catch in TypeScript, try/except in Python. In TypeScript it looks like this:

```typescript
import { query } from "@anthropic-ai/claude-agent-sdk";

try {
  for await (const message of query({
    prompt: "Find and run the appropriate database query"
  })) {
    if (message.type === "result" && message.subtype === "success") {
      console.log(message.result);
    }
  }
} catch (error) {
  console.log(`Session ended with an error: ${error}`);
}
```

Python follows the same pattern: wrap `async for message in query(...)` in `try:` and handle the failure in `except Exception as error:`.